**Q: Does claude-cookbooks link-review do anything special for links to Anthropic's own docs, or are they treated like any other URL?**

They get their own set of checks. In the anthropics/claude-cookbooks repository, `.claude/commands/link-review.md` has a part titled "Specific Checks for Anthropic Content", which tells Claude to verify four things. Links to Claude documentation should point to the latest versions. API documentation links should be current. Model documentation should reference current models, not deprecated ones. GitHub links should use the correct repository paths.

These checks sit alongside the command's general ones for broken links, outdated links, security and best practices. A link that is well-formed but leads to documentation for a deprecated model would still fall short of the Anthropic-specific list.